**Restricted networking that still allows library installs**

Match statistics for an amateur football league arrive as messy spreadsheets, and the league's developer wants Claude to analyze them in a hosted workspace. The workspace should permit package installs and connections to MCP servers while keeping network access limited otherwise.

In Claude Managed Agents, those choices go into an environment. With the Python SDK:

```python
import anthropic

client = anthropic.Anthropic()

environment = client.beta.environments.create(
    name="my-dev-env",
    config={
        "type": "cloud",
        "networking": {"type": "limited", "allow_package_managers": True, "allow_mcp_servers": True},
    },
)
print(environment.id)  # env_...
```

`"type": "cloud"` selects a cloud environment. Inside `networking`, `"type": "limited"` is paired with two flags, `allow_package_managers` and `allow_mcp_servers`, both set to `True`. The returned object's `id` begins with `env_`, and the developer saves that value to pass as `environment_id` whenever a session is started for a new batch of match data.